Farah runs the network at an engineering firm where outbound traffic goes through a proxy server. She set one catch-all proxy environment variable on every developer machine and expected all tools to follow it. Then a developer forwarded her this from Claude Code:

```
Claude Code does not use ALL_PROXY to load your organization's settings
```

The line states a limit of the product. When Claude Code fetches an organization's settings, it does not use the `ALL_PROXY` variable, so the value that Farah configured plays no part in that request. Correcting or re-exporting `ALL_PROXY` won't affect how the settings load. The message is specifically about loading organization settings, and the topic to investigate is Claude Code's fetch and caching behavior for those settings, not the contents of that variable.